The Usage page in the Claude Console, at `platform.claude.com/spending/api-usage`, is where a developer monitors cache hit rate in order to tune a prompt caching strategy. Effective caching can substantially raise actual Claude API throughput with no change to rate limits. The content worth caching is whatever repeats: system instructions and prompts, large context documents, tool definitions, and conversation history.